**The Xero plugin for Claude: an overview**

The Claude marketplace carries a plugin for Xero under the tagline "Access your Xero financials from any conversation." It lets someone who keeps financial records in Xero ask about them directly from Claude. The listing's examples are P&L (profit and loss), cash position, outstanding invoices and top customers, and it notes that there is more beyond these.

The listing describes what comes back as real-time financial summaries and names three features of them. Date ranges are flexible. Year-over-year comparisons are available, which set a period against the same period a year earlier. Links lead back to Xero when deeper analysis is needed.

Access runs in one direction: Claude connects to Xero with read-only access. The listing makes two further statements about the data that Claude retrieves. It is used only to respond to the user's questions, and it is never stored between sessions.

The tool names are consistent with that read-only design. A tool is a named operation that the plugin makes available to Claude, and the Xero plugin lists 20 of them. Nineteen begin with the prefix `get_`, as in `get_cash_position` or `get_contacts`. The one exception is `show_invoices_summary`, which begins with `show_`. None of the 20 names starts with a verb for creating, editing or deleting a record.